**Q: We assemble the `messages` array ourselves and I suspect something rewrites old turns. How do I find those spots before moving to Claude Fable 5.2?**

Run a test session that reports them. On Claude Fable 5.2, a `thinking` block is valid only against the `system` prompt, `tools` and messages that preceded it, and sending it back after one of those changed returns a 400 error by default.

1. Run a session against `claude-fable-5-2`.
2. Send the `thinking-binding-controls-2026-08-01` beta header.
3. Set `prefix_mismatch_behavior: "drop_block"` so affected blocks are dropped and the session continues.
4. Log `input_transformations`.
5. Fix the edit behind every `prefix_binding_mismatch` entry.

This test is for Messages API code that builds its own history. Nothing changes if Claude Code, claude.ai, Claude Managed Agents or the Claude Agent SDK manages the conversation history.